**Q: Our gateway logs full request bodies. Does Claude Desktop's Auto mode review put anything new in those logs?**

Yes. Requests carry a `safeguards` field that describes the session so the model provider can judge each action, and an LLM gateway that logs request bodies records it as well. It holds details such as:

- Auto mode rules, including ones your organization added or, in Code sessions, the user added
- Permission rules and folder paths, the user's home folder among them
- A user name, for example the device login or the part of the Git email address before the `@`
- Git state, like the branch, the remotes, and how many files changed